Lena's team revised a skill that is already registered with Anthropic's API. Her workaround has been to create a brand-new skill for each revision, with "-v2" or "-v3" noted in a wiki, which leaves no shared history under one ID.

The Anthropic Go SDK has a better fit in its beta `client.Beta.Skills.Versions` methods, where a version is added to an existing skill. `Versions.New` takes the skill ID and an `anthropic.BetaSkillVersionNewParams` value, sends POST /v1/skills/{skill_id}/versions, and returns `*anthropic.BetaSkillVersion`. `Versions.List` sends GET to that same path and returns `*pagination.PageCursor[anthropic.BetaSkillVersion]`.

```go
// newParams is an anthropic.BetaSkillVersionNewParams
v, err := client.Beta.Skills.Versions.New(ctx, skillID, newParams)

// listParams is an anthropic.BetaSkillVersionListParams
page, err := client.Beta.Skills.Versions.List(ctx, skillID, listParams)
```

For both of these methods, the string that follows `ctx` is the skill ID.